The Minecraft jar, the world and `eula.txt` for the Agent Battle bot server all end up in `bot/server/`, a directory that comes into being on the first run. The script responsible for fetching the Minecraft server and starting it, in offline mode, is `server.sh`. From inside the `bot` directory of the Agent Battle workshop in anthropics/cwc-workshops, it is started in the background:

```bash
./server.sh &
```